The night before a thesis deadline, a master's student in ecology has only a text file of article ID numbers. He needs a finished, styled reference list and a file to load into his writing software, and he hopes to ask for it all in one message.

Scholar Sidekick, an MCP plugin in the Claude marketplace, supports this. An assistant can chain three of its tools in one prompt:

`resolveIdentifier` → `formatCitation` → `exportCitation`

The first resolves the identifiers into structured bibliographic metadata, the second formats the citations in a CSL style such as APA or Harvard, and the third exports the references to a format such as BibTeX or RIS. The plugin's listing calls this an end-to-end "raw IDs → exportable bibliography" workflow. It is possible because all three tools accept a comma- or newline-separated batch as well as a single identifier.